One test for a grades 3–5 student's revised science model is whether it could have been drawn before the lesson started. If it is a labeled diagram of that kind, it does not count as a revision. A valid model is mechanistic: it shows how and why something happens, and students consider what changed and what it shows now that it didn't before. This non-negotiable and the Model Update phase it governs come from the science reference of `k12-lesson-plan-creation`, in the anthropics/k12-teacher-skills repository.